A team building an e-commerce catalog agent is choosing a base container image and wants as few packages as possible. Their services are written in TypeScript, Python and Go, so any of the three could host the process that runs agent sessions.

For self-hosted Claude Managed Agents (beta), that process is the worker, and its requirements depend on the SDK. The TypeScript SDK worker needs `unzip` and `tar` on the `PATH`, plus Node.js 22 or later. The Python and Go SDK workers need no additional binaries, because those SDKs use their standard libraries for archive extraction.

If the team picks TypeScript, the image must include both archive tools and a suitable Node.js version. Python or Go avoids those additions. In all three cases, the host must be Linux or macOS with `/bin/bash` at that exact path.